**Q: Before I open "Custom settings" for a Claude model in the new Microsoft Foundry portal, what decisions should I have ready?**

Prepare three answers.

- **Deployment name.** It starts out as the model ID, and you can swap in your own, such as `my-claude-deployment`. Choose carefully, since it can't be changed once the deployment exists.
- **Model version.** This one sets the hosting option, Hosted on Azure or Hosted on Anthropic. Expand **Model version settings**, open the dropdown, and take the version labeled with the hosting you want.
- **Region scope.** Select **Global**, or **Data Zone** when the deployment is hosted on Azure. Data Zone produces a US Data Zone Standard deployment, which keeps inference within the United States.

After that, select **Deploy** and wait for provisioning.